To get cited search results from Claude in a single Claude API request, a developer doesn't write any search code. The Python SDK call below asks `claude-opus-5-6` about recent news and declares one tool by type and name:

```python
client = anthropic.Anthropic()
response = client.messages.create(
    model="claude-opus-5-6",
    max_tokens=4096,
    tools=[{"type": "web_search_20260209", "name": "web_search"}],
    messages=[{"role": "user", "content": "What is the latest news on the Mars rover?"}],
)
```

Anthropic's infrastructure carries out the search, and `response.content` holds the cited results. The declared tool is web search, one of the server tools that Anthropic executes.